Locking in uncontroversial facts, such as a witness's role, tenure, responsibilities and reporting structure, is the first task of a deposition outline, done before the witness becomes defensive. The question form for this task is closed, with one fact per question. In Anthropic's claude-for-legal repository, the litigation-legal plugin's `/deposition-prep` skill gives this work to the first numbered part of its outline template, headed `## I. Background`.